An attorney for a health plan expects that any flagged provider will ask, "Which rule did I break, and where did that amount come from?" She wants to know whether an AI-assisted screen can answer. The fraud-detection skill in Anthropic's Claude for Healthcare plugin has a citation gate for this: every finding carries the id of its source row.

If a finding cannot cite its row in the National Correct Coding Initiative (NCCI), Physician Fee Schedule (PFS), Local Coverage Determination (LCD) or List of Excluded Individuals/Entities (LEIE) data, the gate drops it before it ever reaches the model. The gate sits in Detect, the deterministic first stage. The skill's README describes the tool as "Not a black box" and states that every dollar traces to a deterministic source row and every adjudication cites the policy text it relied on.